**I figured adding `offline_access` to the scopes would get refresh tokens for Claude apps gateway, but we sign in with Google Workspace and it isn't doing anything. What am I missing?**

Google ignores the `offline_access` scope, so requesting it won't help. When Google Workspace is the OpenID Connect (OIDC) identity provider for Claude apps gateway, refresh tokens come from the `scopes` and `extra_auth_params` settings in the `oidc` block of `gateway.yaml`:

```yaml
oidc:
  issuer: https://accounts.google.com
  client_id: <your-oauth-client-id>
  client_secret: ${OIDC_CLIENT_SECRET}
  allowed_email_domains: [example.com]
  scopes: [openid, profile, email]
  extra_auth_params: { access_type: offline, prompt: consent }
```

Request `openid`, `profile`, and `email`, and pass `access_type: offline` together with `prompt: consent`. The `${OIDC_CLIENT_SECRET}` reference is the Cloud Run form from the Google Cloud worked example; on GKE that example reads the secret as `${file:/secrets/oidc-client-secret}`.